**Q:** For a full pre-PR pass with pr-review-toolkit, I can list everything I want checked in one message, yes?

**A:** Yes. A comprehensive review with Anthropic's PR Review Toolkit plugin is requested by asking for several aspects at once. The plugin's README shows this request:

```
"I'm ready to create this PR. Please:
1. Review test coverage
2. Check for silent failures
3. Verify code comments are accurate
4. Review any new types
5. General code review"
```

According to the README, such a message triggers all the relevant agents in the plugin, and they analyze different aspects of the pull request. The example covers test coverage, silent failures, comment accuracy, new types and general code review in a single request.